**Seeing a changed resource without read access in the Claude Tag API**

A caller makes a change through the beta Claude Tag API, and the response comes back with the changed resource in it. The same key has no access to the `GET` endpoints. Both behaviors are expected for an Enterprise Admin API key whose only scope is `write:claude_tag`. That scope grants changes and not reads, so a Claude Enterprise organization that also wants to fetch resources separately needs a key with `read:claude_tag`.